**Q: I'm new to this. Once the GL Reconciler is deployed, how do I tell it what to reconcile? And if one discrepancy looks odd afterwards, can I ask about just that one?**

You direct it with steering events, the inputs sent to the agent's session. For the GL Reconciler managed-agent template in Anthropic's anthropics/financial-services repository, the event that starts a session gives two things: a trade date and a list of asset classes. After that, follow-up events can re-trace a single break, that is, one mismatch between the general ledger and the subledger. So yes, the odd discrepancy can be examined on its own. Sample events are in the template's `steering-examples.json` file.